**Rehearsal report: a staging upgrade on Kubernetes**

Our team ran a practice upgrade of self-hosted Claude Managed Agents to 0.20.0 on the staging cluster and recorded four corrections for the production run.

**1. Which connection string to dump from.** We started copying `database.url` out of `cma-server-values.yaml`, the server values file. That file also sets `migrate.database.url`, which is the value to use whenever it is present; `database.url` applies only when it isn't set. We removed the password from the string, because the backup command prompts for it, and changed the certificate path so that it pointed at a copy on the machine running `pg_dump`.

**2. A look at database activity.** Our draft went from the backup directly to Helm. The new release migrates the schema before the server starts, and a long-running query or a long-running transaction can block that migration. Production gets an added step: confirm that `pg_stat_activity` shows neither one, then upgrade the server chart.

**3. A longer wait for a larger database.** Staging is small, but production holds more than a few gigabytes. For that size the command needs `--timeout 30m` so that Helm keeps waiting for the migration. It runs from the top directory of the new archive:

```bash
helm upgrade cma-server kubernetes/server/chart --namespace cma-server -f cma-server-values.yaml --wait --timeout 30m
```

Production also uses autoscaling. With autoscaling, the usual `helm upgrade` doesn't start servers that were stopped, so we will follow the two separate steps for autoscaled servers.

**4. The forwarded connection.** We reach the staging server through `kubectl port-forward`, and the draft never mentioned it. Restarting that command is the final step of starting the new release, done once the server chart and the sandbox chart have both been upgraded.